**The `/claude-api` skill and Opus 4.8**

`/claude-api`, a skill in Claude Code, was updated in version 2.1.154, released May 28, 2026, the same version that brought Opus 4.8 to Claude Code. The update had two parts: support for Claude Opus 4.8, and guidance on migrating from Opus 4.7 to Opus 4.8. The skill is invoked by its slash name:

```text
/claude-api
```